**I'm new to administering Claude Enterprise. Analytics Chat and the Analytics API sound like two names for one thing. Are they?**

They are described as doing different jobs. In Anthropic's webinar "Scaling Claude with Cost Controls," Analytics Chat is the tool that gives natural language answers about costs, which Anthropic also calls plain-English cost answers. The Analytics API is the route for usage and cost reporting. Both belong to the lightweight cost-control setup for Claude Enterprise that Anthropic says one admin can turn on the same day, alongside model defaults and per-teammate spend visibility. An admin who wants a cost answer in ordinary words would look to Analytics Chat, and one who wants usage and cost reports would look to the Analytics API.